**Two rotations of the same Claude Tag credential behaved differently: after mine the ID was unchanged, and after our admin's it wasn't. Bug?**

It's expected behavior, and the difference comes from where each rotation happened. A Bundle credential is a secret that Claude Tag stores so Claude can call an outside service from Slack, and its ID looks like `apc_01SvpyRQK3nN6eH9uhRA7n1q`.

Your rotation presumably went through the Claude Tag API, which is in beta for Claude Enterprise organizations. An API update changes the secret and leaves the ID as it was. When a person replaces the secret in claude.ai, the credential is assigned a new ID, and requests for the old one return `404`. If your admin took that route, list the Bundle's credentials to pick up the current ID.